**Not every Voyage AI key was made in Atlas**

Some applications that use Voyage AI embeddings authenticate with a key obtained on the Voyage AI platform, while instructions built around `ai.mongodb.com` are written for model API keys from MongoDB Atlas. A developer who finds the first kind of key in an existing search service has a dedicated document to read. It lives in the MongoDB documentation under the title "Migrate your applications to use the Atlas Embedding and Reranking API".